Two discoveries let the agent judge account A-2201 correctly in the Agent SDK workshop's account-intelligence breakout from Anthropic: interaction INT-0917, which reports that the executive sponsor is leaving, and the churn playbook `kb-churn-signals`. INT-0917 turns up through calls to `get_ticket` and `list_open_tickets`, which the agent makes because its prompt says "Review interaction history". The playbook turns up through a knowledge base search, prompted by the instruction "Check the sales playbooks".